When a developer wants the certificates that belong to one tunnel on the Claude platform, the request is `GET /v1/tunnels/{tunnel_id}/certificates`, known in the Tunnels API as List Tunnel Certificates. Adding a certificate for that tunnel means switching the method: `POST /v1/tunnels/{tunnel_id}/certificates` is Create Tunnel Certificate. The tunnel's identifier replaces `{tunnel_id}`. Either request needs the header `anthropic-beta: mcp-tunnels-2026-06-22`, and both endpoints can change with no deprecation period because the API is a research preview.